**Shutting down a Zoom Video SDK for Linux client**

Three calls shut down the client in the Zoom plugin's example for the Zoom Video SDK for Linux, and they appear in this order: exit the session, release the SDK's resources, then destroy the SDK object. Ending the session for everyone is an option available to the host through the boolean `endSession` argument of the first call, which the example sets to `false`. By name, the steps are `leaveSession(false)`, `cleanup()` and `DestroyZoomVideoSDKObj()`.

```cpp
// Cleanup
video_sdk_obj->leaveSession(false);
video_sdk_obj->cleanup();
DestroyZoomVideoSDKObj();
```